**Q: Our status monitor runs the same logic for everyone: on `rejected`, move traffic off Enterprise Frontier Safeguards, and on `inactive`, contact Anthropic. A few customers get zero data retention instead. Same handling should be fine?**

Those customers need a separate branch. The two responses you describe are the right ones for customers on Enterprise Frontier Safeguards (EFS): move traffic off EFS when `programs.efs.status` is `rejected`, and ask your Anthropic account team when a feature you rely on is `inactive` and you didn't remove the eligibility mark.

For a customer served with zero data retention (ZDR) instead of EFS, the rules for stopping ZDR replace both of those responses. Have your platform's monitor determine which arrangement the customer is on before it reacts to either value.